Asked at a reading why she opposes AI in poetry, Ingrid gave a firm answer and later noticed that she had mostly repeated lines from her social feed. She is not sure how much of the opinion she worked out herself.

The first lesson of the Claude Academy course "AI Fluency for Creative Work" closes with a reflection on this point. It asks: "Where did your current stance on AI come from: analysis, experience, or the surrounding discourse?" Ingrid would consider whether she reasoned her way to her view, formed it through something that happened to her, or absorbed it from the conversation around her. The question fits the rest of the course, which accepts both "no AI" and "AI integration" as outcomes so long as the outcome results from analysis rather than a default.